**Worked Example: From Causal Chain to Corrective Action in root-cause-capa**

Suppose a part's dimension has drifted and the root-cause-capa skill from Anthropic's Claude for Manufacturing plugin is used to investigate. The skill has Claude write each candidate cause as a chain and not as a label. Its own illustration is:

material lot variation → hardness above nominal → tool wear accelerated → dimension drift

**Evidence.** Each link gets its own For line and its own Against line, both citing the source record. One pair for the whole candidate is not enough. If no record supported "tool wear accelerated", that link would be named as the weak point of the chain.

**Ranking.** Candidates are ordered by evidential strength. This chain receives a Confirm test on one line and a Kill test on another, and the two are never merged into something like "confirm or kill by re-measuring". Should a second candidate be supported equally, both are presented: a stated tie is a real finding, and it names the test that would settle it.

**The closing line.** After the ranking comes one required line for the whole list, "Cheapest discriminating test:". It names the single test, across all candidates, that settles the most for the least effort, and says which candidates it separates.

**The action.** In the 8D, the corrective action report the skill drafts, D4 holds the ranked causes and D5 the corrective actions. Every D5 action states on its own line which D4 link it breaks, as in the skill's wording: "breaks link 2, hardness above nominal, by adding incoming hardness verification". A quarantine or re-inspection breaks no link. It moves to D3 if it is containment, or it is labelled "improvement, not corrective action" and left outside D5.